**More room or less effort? Choosing a fix for unfinished answers**

When a Claude API answer breaks off early, ask whether the request deserved the reasoning that Claude spent on it. A request that needed the reasoning calls for a higher output limit. One that did not calls for lower effort. The limit in question is `max_tokens`, which counts thinking plus text, so a figure sized for the answer alone often falls short on hard requests. The sign that this limit was reached is a `stop_reason` of `max_tokens`.